A site reliability engineer at a ticketing company fixed a domain typo in `values.yaml` for a Claude Enterprise MCP tunnel installed with Helm. The tunnel's setup component issued the server certificate and saved the old domain at its first run. He plans to clear it now and finish after lunch.

That gap is risky: once the stored domain is removed, new pods can't start until setup passes. He should first prepare the `helm upgrade` command that reruns setup, then remove the domain:

```bash
kubectl -n mcp-tunnel patch secret mcp-tunnel -p '{"data":{"tunnel-domain":null}}'
```

The prepared command runs immediately afterward. With Argo CD, a full sync takes its place. An install with another name substitutes that name for `mcp-tunnel`.

For research preview tunnels (**Beta** badge, **Beta token**, or no **Connect tokens** section in claude.ai), release 3.0.0 or later is required.